A graduate student in history is collecting long magazine essays for a literature review. She is building a browsing agent with the Claude API and wants the words of each essay as ordinary text that she can read and quote.

The beta browser toolset's `get_page_text` action fits this job. With input type `BetaBrowserGetPageTextInput`, it returns the visible text content of the page as plain text and gives priority to article content. It is suited to articles, documentation and other text-heavy pages.

The input has a single field, an optional `tab_id`. Omitting it means the active tab is read, so the input can be empty:

```json
{
  "type": "tool_use",
  "id": "call_03",
  "input": {},
  "name": "get_page_text",
  "toolset_name": "browser"
}
```

If an essay is open in a different tab, `tab_id` names that tab.